**Q: In Ruby I ran `bundle add anthropic` and thought I was done. A friend says Claude on Google's Agent Platform needs more than that. True? And what about PHP and Rust?**

**A:** Your friend is right. For Claude Models on Google Cloud (Google managed), Ruby also needs the `googleauth` gem:

```bash
bundle add anthropic
bundle add googleauth
```

PHP also installs two packages, this time in one Composer command:

```bash
composer require anthropic-ai/sdk google/auth
```

Rust enables the `vertex` feature on the `anthropic` crate and adds `tokio` with two features of its own:

```bash
cargo add anthropic --features vertex
cargo add tokio --features macros,rt-multi-thread
```

The clients that you then use are `Anthropic::VertexClient` in Ruby, `Anthropic\Vertex\Client` in PHP and `vertex::Client` in Rust.